**Code review: parsing collaborator responses from the Claude Compliance API (Python)**

The function under review reads the parsed JSON body of the List project collaborators endpoint, `GET /v1/compliance/apps/projects/{project_id}/collaborators`:

```python
def read(body):
    ids = [entry["user_id"].strip() for entry in body["data"]]
    next_number = int(body["next_page"])
    return ids, next_number
```

**Comment 1: not every entry is a user.** The `data` array is a discriminated union, so the `type` field decides which other fields are present. Its values are `"user"` (an individual), `"group"` (an RBAC, or role-based access control, group), `"organization"` (the whole organization) and `"organization_role"` (everyone holding a given organization-level role). A `"group"` entry, for instance, identifies the group through `group_id`, a tagged ID, and reading `user_id` from it fails.

**Comment 2: `user_id` can be null.** A user whose account was deleted after the grant appears with a null `user_id`, so calling `.strip()` on it raises an error.

**Comment 3: `next_page` is not a number.** It is either null or an opaque token whose format may change without notice. It should be passed untouched as the `page` query parameter of the following request, and `has_more` indicates whether further records exist.

The revised version branches on `type` and leaves the token alone:

```python
ID_FIELD = {
    "user": "user_id",
    "group": "group_id",
    "organization": "organization_uuid",
    "organization_role": "organization_role",
}

def read(body):
    rows = [
        (e["type"], e[ID_FIELD[e["type"]]], e["role"])
        for e in body["data"]
    ]
    page = body["next_page"] if body["has_more"] else None
    return rows, page
```